Moved into a fresh container, a wine-pairing recommender gets a 401 error on its first Claude request. The developer's instinct is to paste a key into the Java code.

A 401 is what the Claude API returns when an Anthropic Java SDK client calls it without a credential, and neither `apiKey()` nor `authToken()` has a default value. The container needs a credential, but it does not have to be set by hand:

```java
AnthropicClient client = AnthropicOkHttpClient.fromEnv();
```

Besides reading system properties and environment variables such as `ANTHROPIC_API_KEY`, `fromEnv()` can find a credential from a CLI sign-in or from Workload Identity Federation. With either of those in place where the recommender runs, that line needs no key or token. Supplying one directly remains possible: `apiKey()` accepts a Developer API key, and `authToken()` accepts an access token, such as one that federation issues.